**Q: If Claude messages my other Claude Code session, that session gets the whole chat and the files I was editing, right?**

No. In Claude Code, Claude can message another parallel session (a separate Claude Code instance working its own task in its own Git worktree), for example when a change in one session affects the other session's work. The message carries only the text that Claude writes. It does not carry the conversation history, and it does not carry files. Each session keeps its own conversation and context window. If session A renames a function that session B depends on, session B learns from the message only what Claude put into words, so the relevant details need to be in the message itself.